`client.beta().organization().workspaces()` is the beta resource in the Anthropic Rust SDK for an organization's workspaces. `create(WorkspaceCreateParams)` calls `POST /v1/organizations/workspaces`. `retrieve(WorkspaceRetrieveParams)` uses GET and `update(WorkspaceUpdateParams)` uses POST on `/v1/organizations/workspaces/{workspace_id}`. Each of the three returns `BetaWorkspace` after being awaited. `list(WorkspaceListParams)` calls `GET /v1/organizations/workspaces` and returns `Page<BetaWorkspace>`.

```rust
// params is a WorkspaceCreateParams; returns BetaWorkspace
client.beta().organization().workspaces().create(params).await
```